Inside a drag-and-drop workflow tool, a veterinary clinic's IT contractor is wiring up an appointment-follow-up agent. Every step is a hand-filled HTTP box, so no library fills in headers for her. She wants to know which extra line each box needs.

Certain Claude API endpoints are beta APIs that demand their own value in the `anthropic-beta` header on every request:

| Required value | Endpoints |
| --- | --- |
| `managed-agents-2026-04-01` | `/v1/agents`, `/v1/sessions`, `/v1/environments` |
| `mcp-tunnels-2026-06-22` | `/v1/tunnels` |
| `agent-memory-2026-07-22` | `/v1/memory_stores` and sub-resources |

Because her requests are raw HTTP, she types the matching value into each box. A Claude SDK's `client.beta` namespace would add it automatically. In the memory store boxes she enters only the memory value, since pairing it with `managed-agents-2026-04-01` returns a `400` error. On Claude Managed Agents for Amazon Bedrock, memory store endpoints take `managed-agents-2026-04-01` instead.